While building a trace viewer, an observability engineer named Oksana finds model calls from Claude for PowerPoint hanging under an unexpected node, and a few that belong to no conversation turn at all.

These are `agent.subagent_stream` spans, which Claude for M365 sends to a custom OpenTelemetry collector (Claude Enterprise or direct-provider deployments) for model requests made by visual checks, slide workers and the check behind Word's `explain_edits` tool. The parent is the `agent.tool_execution` span of the tool call that started the request.

When Claude builds several slides at once with `delegate_slides`, which needs a Claude account sign-in, the slide workers' requests and visual checks sit under the `delegate_slides` span, not under the span of the worker's own call.

The unattached ones are expected too. If several tools are running and the add-in cannot tell which made the request, the span becomes a root span with its own trace ID.